A solo developer is prototyping a recipe-scaling assistant whose agent runs in containers on a spare machine. He came across a cURL command for creating a session that reads a token from `ANTHROPIC_AUTH_TOKEN`, and he assumes he must configure identity exchange before he can try anything.

He has another option. That token comes from Workload Identity Federation, where a workload's identity token is exchanged for an access token after setup with the default `workspace:developer` scope. It is one of several credentials that the Claude API accepts. An API key also works for creating a session in Claude Managed Agents (beta).

Since he already has an API key, he can use it to create sessions, including ones whose `metadata` field points to a recipe file. Should he use a federation token with cURL later, he sets `ANTHROPIC_AUTH_TOKEN` only in that shell, because it takes precedence over federation settings.